**Decision guide: judging whether summary indexing helps your RAG system**

Summary indexing, Level 2 of the Claude Cookbook guide to Retrieval Augmented Generation (RAG) published July 2, 2024, adds a Claude-written summary to each chunk for both embedding and retrieval. The aim is to give the model a brief overview alongside the detailed full text, which could make answers more accurate and relevant. Since the gain is a possibility rather than a promise, the guide's Python code measures it in two ways.

```python
level_two_db = SummaryIndexedVectorDB("anthropic_docs_v2")
level_two_db.load_data("data/anthropic_summary_indexed_docs.json")

avg_precision, avg_recall, avg_mrr, f1, precisions, recalls, mrrs = evaluate_retrieval(
    retrieve_level_two, eval_data, level_two_db
)
e2e_accuracy, e2e_results = evaluate_end_to_end(answer_query_level_two, level_two_db, eval_data)
```

**If the question is whether the right chunks are found,** read the output of `evaluate_retrieval`. It reports precision, recall, Mean Reciprocal Rank (MRR) and F1 for the retrieval function `retrieve_level_two`.

**If the question is whether final answers are correct,** read `evaluate_end_to_end`. It runs `answer_query_level_two`, which sends one user message to `claude-haiku-5-5` through `client.messages.create` with `max_tokens=2500`. The score reflects the prompt as well as retrieval. That prompt holds the question in `<query>` tags and the context in `<documents>` tags, forbids preamble like "Here is the answer", and permits departing from the context only when Claude is 100% sure that it already knows the answer.

**If the question is whether showing summaries to the model helps,** check one detail first. As published, `answer_query_level_two` obtains its context from `retrieve_base(query, db)`, not from `retrieve_level_two`. It still searches the summary-indexed database passed to it, but the context string comes from the other function. Switch the call before attributing end-to-end accuracy to the `retrieve_level_two` context.

**If token usage is a concern,** the guide suggests skipping the full end-to-end evaluation, and it warns that full runs may hit rate limits depending on usage tier.